# Mid-conversation system messages in the Claude Messages API

A Messages API request normally carries its system instructions in the top-level `system` field, ahead of every message. Prompt caching rewards that position. The cache reuses the stable beginning of a prompt, called the prefix, and a system prompt that never changes is part of it, so later turns hit the cache.

The same position works against an instruction that turns out to be needed only partway through a session. Any edit to the top-level `system` field alters the very start of the prompt, and the cache is invalidated for everything after it.

A mid-conversation system message avoids the edit. The developer appends a message with `{"role": "system"}` to `messages` at the point where the instruction starts to apply. The cached prefix is the same as before, so the next request still reads it from cache. The new text is also applied as a system instruction and not as ordinary user text.

The feature is stable, and these models support it:

- `claude-fable-5-2`, `claude-fable-5-1`, `claude-fable-5`
- `claude-mythos-5-2`, `claude-mythos-5-1`, `claude-mythos-5`
- `claude-opus-5-6`, `claude-opus-5-5`, `claude-opus-5`, `claude-opus-4-8`
- `claude-sonnet-5-6`, `claude-sonnet-5-5`
- `claude-haiku-5-5`

An application on any other model can migrate to one of these or keep using the top-level `system` field.

Mid-conversation system messages are eligible for zero data retention (ZDR), with restrictions that apply to Covered Models. They are a request-shape capability of the Messages API: the messages take the standard inference path, and nothing is stored server-side after the response.